"Document-producing analyst" is one of the archetypes (starter agent patterns) that Anthropic's launch-your-agent skill offers founders building on Claude Managed Agents. It covers a research or finance task whose deliverable is a graded artifact, for example a DCF (discounted cash flow) model in .xlsx judged against a rubric. The skill's examples bank traces it to the DCF example in the Outcomes and Skills docs. Its next directions are file-based rubrics, pptx/docx variants, and a recurring refresh on a deployment.